**Q: How is `tool_library.py` in the agent-sdk-workshop organized?**

A: By tool category, meaning a named group of tools such as `knowledge`. In this Python file from Anthropic's agent-sdk-workshop repository, every category has three parts. Its block opens with the functions decorated with the Agent SDK's `@tool`. A `create_sdk_mcp_server()` call follows and gathers those functions into a server. The third part sits apart from the block: an entry in the `TOOL_CATALOG` dict at the bottom of the file.

For a `notifications` category holding one `@tool` function named `send_slack_message`, the last two parts look like this:

```python
notifications_server = create_sdk_mcp_server(
    name="notifications", version="1.0.0",
    tools=[send_slack_message],
)

TOOL_CATALOG = {
    ...
    "notifications": (
        notifications_server,
        ["mcp__notifications__send_slack_message"],
    ),
}
```